**Q: Who actually publishes `httpx2`? It turned up next to the Anthropic SDK, and a familiar name with a digit on the end looks like a fake package to me.**

Pydantic publishes it, and the repository is `github.com/pydantic/httpx2`. The package is the maintained fork of `httpx`, it comes from the original author of `httpx`, and its versions are on the 2.x line. You see it because the `anthropic` Python SDK moved its HTTP layer from `httpx` to `httpx2` in 1.x, which makes it the SDK's own dependency.

Your reaction is a common one. Human reviewers and supply-chain scanners flag unfamiliar names as possible typosquats, meaning malicious packages named to resemble popular ones. When a change introduces `httpx2` to a project, add one line stating this provenance so that the reviewer has the answer up front.